An open-source SQL tuning assistant ships with Claude Opus 5.6 as the expert that its working model calls on for hard queries. A user files an issue: his organization can't meet that model's data retention requirement, and he fears that picking another expert will force him to change the working model as well.

It won't. In the advisor tool (beta), the working model is the executor and the expert is the advisor. Claude Opus 5.6 (`claude-opus-5-6`) and Claude Opus 5.5 (`claude-opus-5-5`) can advise the same executors. What separates them is that Opus 5.6 is a Covered Model, requiring 30-day data retention unless the organization qualifies to use such models with zero data retention, and Opus 5.5 is not.

On the Messages API, the fix is one value: set `model` inside the `advisor_20260301` tool definition to `claude-opus-5-5`, leaving the request's top-level `model` alone.